**I maintain a big old codebase and I'm curious whether anyone has tried bringing Claude Code up to speed the way you would a new hire. Has that been done on something large?**

Brendan MacLean did it at MacCoss Lab, on a codebase of 700,000 lines. The lab has a methodology for onboarding new developers to that codebase, and MacLean applied the same methodology to Claude Code. According to Anthropic's Claude Resources page, the approach works on Claude Code too. MacLean is a Claude Developer Ambassador, and his lab is part of Anthropic's Claude for Open Source program. The account of how he did it is titled "Onboarding Claude Code like a new developer: Lessons from 17 years of development."